Teachers across a school district have written lesson-planning extensions for Claude, one per course. The district's developer gathers 230 different IDs into one request to switch them all on, and the whole request is refused:

```text
plugin_ids: must hold at most 200 distinct entries when it adds one
```

The extensions are plugins, and the request adds them to a Bundle, the set of instructions, repositories, plugins, credentials and domain entries that the Claude Tag API manages. That API is a beta for Claude Enterprise organizations only. Its plugin errors all have status `400` and come from requests that add a plugin to a Bundle.

This one is `plugin_limit_exceeded`. It applies when the request adds a plugin and `plugin_ids` holds more than 200 distinct IDs. The developer has to remove at least 30 of the 230 and send 200 or fewer.